**Q: Someone told me Claude Code now files feedback reports on its own when a session goes badly. True? And can I stop it?**

Only partly true: Claude writes a draft, and you are the one who sends it. Claude Code 2.1.247 added a tool called `SendFeedback`. When something goes wrong in a session, Claude can use it to draft a feedback report. You then review that draft and send it from the `/feedback` command. If you would rather not have Claude prepare these drafts at all, the feature can be turned off with the `feedbackDrafts` setting.